**Q: Refused request in my batch, and no token to resume it. Bug?**

I enabled Resumable Messages on every request in a Claude Message Batch. One came back as a refusal with no resumption token. I thought turning the feature on meant every early stop gave me one.

**A:** That's expected behavior. Enabling Resumable Messages (beta, header `resumption-2026-10-08`) doesn't promise a token. A refusal in a batch never carries one, so handle it through the process for retrying refused batch requests rather than by resuming. Refusals aren't the only case either: a batch request can also stop early for other reasons and still return no token. Treat a request as paused and resumable only when its message has `stop_details.resumption` with `type` set to `available`, and give tokenless stops their own branch in your code.